Code that calls `client.messages.stream(...)`, passes `stream=True`, or uses the beta tool runner with streaming turned on is making a streamed Claude API request. If that request includes tools the developer defined, the recommendation is to let their input flow unbuffered, provided the client can handle invalid JSON. Every such tool needs the setting individually, so a request with three user-defined tools carries it three times. The setting is `eager_input_streaming: true`.